**Automatic updates for custom plugin marketplaces (Claude Desktop)**

Automatic marketplace updating was an option added in Claude Desktop v1.24012.0, released on 2026-07-21. It let the app keep a custom plugin marketplace, meaning a source of plugins added to the app, up to date without a manual refresh. Two marketplace fixes came with it. A marketplace refresh had been reporting success before its sync had run, and re-adding a marketplace that was already present had failed to refresh its contents. Both problems were corrected in that version.